# Code Review: A Python Helper for Claude Cache Read Costs

The submitted helper estimates what the Claude API charges for cache hits. A cache hit, listed as "cache hits and refreshes," is a read of a prompt prefix from the prompt cache, and the read refreshes that prefix. Writing the prefix is billed separately as a "5m cache write" or "1h cache write," for the 5-minute or 1-hour cache.

```python
BASE_INPUT = {"Sonnet 5": 2, "Sonnet 5.6": 2, "Fable 5": 10,
              "Fable 5.1": 10, "Haiku 5.5": 0.10}  # USD per million tokens

def read_cost(name, tokens):
    return tokens / 1_000_000 * BASE_INPUT[name] * 0.1
```

**Problem 1: one multiplier for every model.** Claude Sonnet 5.6, 5.5 and 5 share $2 input, $2.50 and $4 cache writes and $10 output per million tokens, but hits cost $0.10 on Sonnet 5.6 and 5.5 and $0.20 on Sonnet 5. Claude Fable 5.1, Mythos 5.1, Fable 5 and Mythos 5 share $10 input, $12.50 and $20 writes and $50 output, yet hits are $0.25 on the 5.1 pair and $1 on the 5 pair. The helper overstates Sonnet 5.6 twofold and Fable 5.1 fourfold.

**Problem 2: Claude Haiku 5.5 has two tiers.** Prompts up to 100,000 tokens pay $0.10 input, $0.125 and $0.20 for writes, $0.01 for hits and $0.50 output. Longer prompts pay $0.50, $0.625, $1, $0.05 and $2.50.

**Suggested revision:**

```python
CACHE_HIT = {"Sonnet 5": 0.20, "Sonnet 5.6": 0.10,
             "Fable 5": 1.00, "Fable 5.1": 0.25}

def read_cost(name, tokens, prompt_tokens):
    if name == "Haiku 5.5":
        rate = 0.01 if prompt_tokens <= 100_000 else 0.05
    else:
        rate = CACHE_HIT[name]
    return tokens / 1_000_000 * rate
```